Two colleagues at a software reseller, Wen and Oksana, each fetch the notices that Anthropic has sent to their organizations. They use different API keys, and Wen's results lack an entry that Oksana can see.

Both are calling List Review Notices, a beta endpoint of the Claude API:

```http
GET /v1/compliance/review/notices
```

It lists Anthropic's notices to the organizations that the API key can reach, newest first by default. A second condition applies: a notice is returned only if the API key can read every case in its `case_ids`. If Wen's key can't read even one of the review cases in that field, the notice is left out of his results.

To read one notice, they use Get Review Notice with the notice's ID as `{notice_id}`:

```http
GET /v1/compliance/review/notices/{notice_id}
```